**Shortcut idea: verify each Access Transparency inclusion proof against whatever checkpoint arrives in the same response. Safe?**

Only after you vet that checkpoint. An inclusion proof shows that an event's leaf is in the transparency log (in beta, read through the Compliance API), and its response can carry a different checkpoint, or signed commitment to the log's contents, from the one you hold. Until checked, it is untrusted.

Before verifying anything against it, do three things. Compare its first line byte for byte with the origin you derived, `axt.anthropic.com/<your organization UUID>`. Verify its signatures. Then link it into your history with a consistency proof, which shows that the log is append-only between the checkpoints. After that, walk the audit path to its root hash.